**Getting the complete Claude Platform with AWS sign-in and billing**

Developers who want every Claude model and capability, in the native Claude experience, can have them while authenticating and paying through AWS. Anthropic describes an API option that opens the full Claude Platform with authentication and billing native to AWS, plus what it calls "dual commitment retirement." That option is Claude Platform on AWS.